# Welcome note for a new plugin administrator

You are taking over plugin administration for our Claude Enterprise organization, so this note explains how to tell whose plugin you are looking at. The Plugins API is for Claude Enterprise organizations only: Claude Console organizations and organizations with HIPAA readiness enabled cannot use it. Reads take an Enterprise Admin API key with the `read:plugins` scope.

Begin with `owner`. The value `{"type": "organization"}` marks a plugin in one of our marketplaces, and `{"type": "user", "user_id": "user_..."}` marks one in a member's personal marketplace. Either way, `marketplace_id` begins with `marketplace_`. Two plugins can share a `name` if they sit in different marketplaces. An organization-owned plugin keeps its name for good, whereas a member can change the name of their own plugin by renaming it in claude.ai.

Ownership also decides whether the installation fields mean anything. For our plugins, `organization_installation_preference` holds the organization-wide value, and `organization_installation_preference_inherited` tells you whether the marketplace's default supplies it. A member's plugin has `null` in both.

Authorship is a separate field, `created_by`:

- An API key appears as `{"type": "api_actor", "api_key_id": "apikey_..."}`.
- A person working in claude.ai appears as `{"type": "user_actor", "user_id": "user_...", "email_address": "..."}`, and the email address might be `null`.
- `null` means that no creator is on record, which is the case for plugins synchronized from Git.

Other actor types might turn up, so do not treat those two as the full set.

When a colleague sends you an ID, look it up with `GET /v1/organizations/plugins/{plugin_id}`. A `400` tells you that the value lacks the `plugin_` prefix, as a pasted marketplace ID would. A `404` tells you that the prefix is fine but our inventory holds no such plugin.